**When another program holds port 53280**

Marek maintains his company's own authorization server, where OAuth clients register themselves. He allowlisted exactly one callback, `http://127.0.0.1:53280/callback`, the default redirect URI that Claude Desktop uses for sign-in to managed MCP servers (remote servers that an administrator adds). On a few Windows laptops in the design department, Claude Desktop is registering with a different port, which his allowlist doesn't cover.

This is expected behavior in Claude Desktop 20.24353.0 or later. If port `53280` is already in use, or Windows reserves it, the app registers its own client with another port. An authorization server that lets clients register themselves should therefore allow any port of `127.0.0.1`, not only `53280`. Marek widens the rule to all ports on that loopback address, so the fallback registration is accepted.